A team whose observability tool does not appear among Anthropic's listed partners can still send it traces of Claude traffic. Partner status is not the test. The condition is that the receiving platform accepts the OpenTelemetry Protocol, abbreviated OTLP. This holds for OpenTelemetry traces (complete records of single requests, made of steps called spans) produced by the Claude API as well as for those produced by the Anthropic SDK.